A command-line tool that drafts commit messages with Claude gives odd results on some repositories. Its author wants to watch what goes to the Claude API and what comes back, and has started scattering print statements around every call.

The Anthropic Rust SDK, which is in beta, already logs through the `tracing` crate. Seeing each request and response takes two steps. First, add a subscriber, the component that receives `tracing` output. One option is this line at the start of the program:

```rust
tracing_subscriber::fmt::init();
```

Second, run the program with this environment variable set:

```bash
RUST_LOG=anthropic=debug
```

With the subscriber added and the variable set, the SDK's log shows every request and response while the tool runs. The author can remove the print statements and compare the traffic for a repository that works with one that doesn't.